**Q: Since Get billing information in Zoom has an `:admin` scope, I assume Update billing information does too?**

It does not. In the granular OAuth scopes reference of the Zoom plugin (Anthropic's `knowledge-work-plugins` repository), Get billing information lists both `billing:read:billing_information:master` and `billing:read:billing_information:admin`, but Update billing information is listed with a `:master` scope only. It is one of several master-only Zoom Billing endpoints, which include:

- Update billing information: `billing:update:billing_information:master`
- List upcoming renewal accounts: `billing:read:list_upcoming_renewal_accounts:master`
- Download subaccounts' billing invoice reports: `billing:read:download_invoice_reports:master`
- Delete subaccounts' billing invoice report: `billing:delete:invoice_report:master`

Two of those four are `read` scopes, so a Billing endpoint that only reads data does not always have an `:admin` option.